Someone setting up the email-agent demo from anthropics/claude-agent-sdk-demos at its 2025-08-01 release had written help for several tasks. Configuring the environment was covered by examples, calling the TypeScript class EmailSearcher was covered by API documentation, and getting the project set up and using it was covered by the README. Together these made up the documentation of version 1.0.0.